**Questions and answers on the clinical-trial-protocol-skill**

*What is it?* It is a skill in the Life Sciences Marketplace for Claude Code, which is Anthropic's life-sciences GitHub repository. Beginning from an idea for an intervention, it produces clinical trial protocols for either medical devices or drugs. The design is modular, with a separate subskill file for each step, and waypoint-based, with analysis data saved to files along the way.

*When is it supposed to be used?* The skill's description lists requests such as "Help me design a clinical study", "Research similar trials for [intervention]", "Create a clinical trial protocol" and "Generate protocol for [device/drug]". It also names the development of FDA submission documentation for investigational products.

*Does it depend on an outside server?* Yes. The clinical trials MCP server, which provides tools for searching trials and retrieving their details, is required. Installation is done by dragging a `.mcpb` file into Claude Desktop, and manual configuration in Claude Desktop settings is the alternative. Connectivity to the server is tested automatically by Step 1 at startup.

*Why are the subskill files not all read at the beginning?* The skill directs Claude to load a subskill only when its step executes. Its stated reason is that pre-reading all subskills wastes context and memory.

*What if earlier work already exists?* The workflow resumes from existing waypoints automatically.

*Is any code included?* The `scripts/` directory contains two files. `sample_size_calculator.py` performs statistical power analysis, and `test_sample_size_calculator.py` provides its unit tests.